The morning-note skill from Anthropic's anthropics/financial-services repository gives Claude three editorial instructions about content. It says to be opinionated, because in its view "morning notes that just summarize news without a view are useless". It says to lead with the most important thing and not bury the headline. It also says to distinguish actionable events, such as earnings and M&A, from noise, such as minor analyst notes and non-events.